A backend developer named Kwame updates the model name in his company's support chatbot, and the requests start coming back as errors. His organization uses the Claude API with zero data retention (ZDR), and the new model is Claude Opus 5.6, called as `claude-opus-5-6`.

Anthropic's changelog entry of Dec 21, 2026 describes this case. Claude Opus 5.6 requires data retention by default. On the Claude API, a customer who has ZDR and isn't eligible to use it with Claude Opus 5.6 gets an error on requests to that model until the customer turns data retention on. If Kwame's organization is in that position, the errors will continue for as long as retention stays off, and turning retention on is the step that ends them.